A Rust developer who wants the full list of methods for calling the Claude API, or a complete program to study, can find both on disk once the `anthropic` crate is installed. Look under `~/.cargo/registry/src/`: the method list is the crate's `api.md`, and the programs are in its `examples/` directory. Code may also need changes after an upgrade as small as 0.1 to 0.2, since this Rust SDK is a beta and its minor releases can alter the interface.